**Q: I run developer relations at an API company, so I'm curious: what was going wrong for Mintlify's customers before Mintlify brought in Claude?**

Anthropic's case study of Mintlify, the developer documentation platform, describes two persistent problems. One was support load: developer relations teams were overwhelmed by repetitive questions whose answers were already in the documentation, which tied up significant support resources at enterprise customers with thousands of API developers.

The other was documentation falling behind rapidly evolving codebases. API endpoints changed, code examples went out of date and parameter names drifted, often unnoticed for weeks or months. Technical writers who reviewed commits by hand couldn't keep up with the volume of changes, and the resulting gaps eroded developer trust.